**`BetaAsyncAbstractBrowserToolset20260801`, plus its computer sibling**

`BetaAsyncAbstractBrowserToolset20260801` is the async browser toolset class of Claude's Python SDK, and `BetaAsyncAbstractComputerToolset20260801` is the async computer toolset class. The browser toolset lets Claude navigate, read and interact with webpages, and the computer toolset gives it desktop screenshots, mouse and keyboard. Both toolsets are in beta. The Python SDK's browser toolset guide and computer toolset guide cover these async classes.